An MCP tunnel leaves your inbound firewall rules alone. The tunnel is how Claude reaches a Model Context Protocol (MCP) server in your private network, and each of its connections begins inside that network. Since your side starts them, the firewall needs no inbound rule for the tunnel to work. This holds for MCP tunnels in Claude Enterprise, where they are available, and on Claude Platform, where they are in research preview.